A coding agent's developer assumes that once a long history has been summarized, the agent may freely gain a tool or reworded instructions. On the Claude Messages API, compaction is the feature that summarizes context at a token threshold, and it does not exempt later edits from prefix checks on thinking blocks.

Anthropic tested this on November 9, 2026, on Claude Opus 5.5 and Claude Fable 5.2, with adaptive thinking, no caching, `prefix_mismatch_behavior` set to `"error"`, and a 50,000-token trigger. A request of about 55,700 tokens compacted, and its reply held a compaction block followed by a thinking block. Sending that reply back with one new user turn succeeded. Adding one tool to `tools`, or rewording the system prompt, got a 400 error. Under that setting, the agent keeps both unchanged when returning such a reply.